**Why did compaction barely shrink my Claude conversation? I'm keeping most of the turns verbatim to be safe.**

That choice is the cause. With keep-tail compaction (beta on the Claude Messages API, header `compact-2026-09-04`), only the messages before your cut point are summarized. The turns you keep are sent back to Claude at their full length, after the summary block, so they take up as much space as they did before. Each additional turn you retain reduces the room that the compaction frees.

The fix is to move the cut later in the history, so more turns are summarized and fewer are carried over. Decide how many recent turns really need their exact wording and keep those. For a sense of scale, Anthropic's Python example sets `KEEP_TURNS = 2`.